**Decision guide: Automation, Augmentation or Agency?**

Claude Academy's course "AI Fluency: Framework & Foundations" names three ways people engage with AI: Automation, Augmentation and Agency. The questions below help sort a piece of work into one of them.

*Do you already know the task and only need it done?* That describes Automation. You provide instructions, and the AI completes the specific task those instructions define. Asking an AI to turn a list of meeting notes into a table is a typical case, since the person has decided what the output should be.

*Do you want a partner for the thinking as well as the doing?* That describes Augmentation. Here the person and the AI collaborate, both on creative thinking and on carrying out tasks. A writer who develops an article's argument back and forth with an AI, and then drafts it together with the AI, is working this way.

*Do you want the AI to act for you without a separate instruction for each step?* That describes Agency. You configure the AI so that it works independently on your behalf. The effort goes into establishing what the AI knows and how it behaves, not merely into handing over individual tasks.

Automation and Agency are worth comparing directly, because in both the AI does work for the person. What differs is the person's contribution. Under Automation, the contribution is an instruction for a specific task. Under Agency, it is the knowledge and behavior patterns that shape how the AI then operates on its own. Augmentation is the one of the three that the course describes as a partnership.